When an AWS account still has Outbound web identity federation at its default of off, a workload cannot obtain an STS token to exchange for Claude API access through Workload Identity Federation (WIF). Its calls to `GetWebIdentityToken` fail until someone turns the account-level flag on, for example from the IAM **Account settings** page. The failure is reported as `OutboundWebIdentityFederationDisabledException`.